Claude Code 2.1.205 added three safeguards. Auto mode gained a rule that blocks tampering with session transcript files, and it began asking before running `rm -rf` on a variable it can't resolve from context. Background task notifications also started stating explicitly that no human input has occurred, which prevents fabricated in-transcript approvals from being acted on.